After an id mismatch stops a Terraform apply for a customer-held Enterprise Frontier Safeguards (EFS) bucket on Amazon S3, there are two ways forward. An accidental mismatch is fixed by reading the kept value in the error, shaped `anthropic-efs:<organization id>` or `anthropic-efs:<organization id>:<user profile ID>`, and supplying those ids again; a value with a single colon means `user_profile_id` is left out. An intended change replaces the IAM roles, which ends Anthropic's access if "Test setup" already passed. It needs the new ids as `-var` arguments plus one more argument:

```bash
"-replace=terraform_data.first_external_id"
```